**Q: Our team sometimes can't get a note out until three days after a company reports. Does the earnings-analysis skill in anthropics/financial-services just forbid publishing at that point?**

No, but it asks for the delay to be stated. The timeliness checklist of the earnings-analysis skill, in the earnings-reviewer plugin of Anthropic's anthropics/financial-services repository, calls for an earnings update to be published within 24-48 hours of the earnings release. When the report comes out later than 48 hours, the checklist says it should be acknowledged as a "delayed reaction". A note published three days after the release falls past that limit, so it should carry that acknowledgment.